**Q: Hi! I'm playing with the Customer Support Agent from claude-quickstarts and I'd love to see just the chat window without the sidebars. Is there a way to do that, and what are the other commands?**

There is: `npm run dev:chat` starts the chat-only UI. The CLAUDE.md guide in Anthropic's claude-quickstarts repository lists these commands for the Customer Support Agent:

```bash
npm install        # install dependencies
npm run dev        # full UI
npm run dev:left   # left sidebar
npm run dev:right  # right sidebar
npm run dev:chat   # chat only
npm run lint       # lint
npm run build      # build, full UI
```

Plain `npm run dev` gives the full UI, and the three suffixed scripts are its variants. For builds, `npm run build` produces the full UI, and the guide points to package.json for the build variants.